`meetingsdk-react-sample`, `meetingsdk-angular-sample`, `meetingsdk-vuejs-sample` and `meetingsdk-javascript-sample` are four official Zoom repositories, each showing the Zoom Meeting SDK in a different front-end setting. The first three are integration samples for React, Angular and Vue.js respectively, and the fourth is a vanilla JavaScript sample. All four appear in the list of official Zoom samples kept by the Zoom plugin in Anthropic's knowledge-work-plugins repository.